Oluwaseun, an independent developer, has a plan for a new team within the Model Context Protocol (MCP) project that would build a concrete solution, and he has two people willing to run it. He has been sending private messages to names he found in commit logs, hoping someone can endorse the idea.

What he needs is sponsorship, and there is a set place to request it. A proposed MCP working group needs sponsorship, and so do its Leads, the people who provide its operational leadership. Proposers ask on the MCP Discord, either in the channel closest to the topic or in `#wg-ig-group-creation`. If an existing channel already discusses his subject, Oluwaseun can post the request there. Otherwise `#wg-ig-group-creation` is available. The charter is submitted after sponsorship is secured.